`stage_shows_preview` is a setting in `merchant_agent/config.py` for the merchant agent in anthropics/commerce-agents, and it is on by default. While it is on, the staging tools (the `stage_*` tools that record proposed writes) emit the `change_preview` card. The MCP server turns the setting off because its executor events do not reach the operator, so the hosted agent calls `present_change_preview` instead. That tool can also show an earlier change again. Displaying the preview card does not mark anything approved.